During a code review at a language school's software shop, Mei notices that a junior colleague calls Zoom's iOS meeting services straight from several view controllers. She asks where those calls are supposed to live.

According to the Zoom plugin for Claude, a partner-built plugin in Anthropic's knowledge-work-plugins repository, they belong in the SDK adapter layer. The iOS architecture guide in the plugin's Meeting SDK skill describes this layer as "MobileRTC service wrappers", meaning code that wraps the MobileRTC services the app uses for meetings.

Mei's review comment can therefore be short: take the MobileRTC calls out of the UIKit/SwiftUI app layer and put them behind wrappers in the adapter layer, separate from meeting orchestration and from the backend signature/token service. Among the reasons the guide gives for its four-layer split is that upgrade drift becomes easier to isolate.